Sending images to Claude, defining tools and using caching do not require giving up asynchronous, half-price processing. A workload that relies on vision, tools or caching in ordinary Messages API calls can keep those features when its requests are grouped into a batch. Most Messages API features, though not all of them, carry over to the Claude Message Batches API (`POST /v1/messages/batches`).